The science reference file of Anthropic's `k12-lesson-plan-creation` skill, kept in the GitHub repository anthropics/k12-teacher-skills, defines a grades 9–12 band built around mathematical modeling, societal dimensions and sustained investigation. A high school science lesson produced under it moves through six phases in a fixed order: Launch Phenomenon, Investigation, Scientific Argumentation, Explanation/Modeling, Science-Society Connection and Formative Check. The skill is one of the agent skills included with Claude for Teachers, and it builds classroom-ready, standards-aligned lesson plans.